**Q: A coworker told me that with Lex's Detective plugin you can just ask for "the Detective" to look something over. Is that right, and what comes back?**

Your coworker has it right. The plugin is "What If the Detective Built This", listed in the Claude marketplace and credited to Lex, and its listing says it will "give a plain-verdict review when asked to have the Detective take a look." The trigger is the user's request for the Detective, and the result is a review that states its verdict plainly. That review sits alongside the plugin's general aim, which is finding out what actually happened before anyone acts.